File creation in Claude, according to Anthropic's announcement of September 9, 2025, "turns projects that normally require programming expertise, statistical knowledge, and hours of effort into minutes of conversation." Anthropic cited customer segmentation analysis, sales forecasting and budget tracking as uses, saying that Claude handles the technical work and produces the files that the user needs.